**`applyFlagSettings()` in the TypeScript Agent SDK**

`applyFlagSettings()` is a TypeScript Claude Agent SDK method that applies settings at runtime. Like the other mid-session controls, it is called on the object `query()` returns for a session started with streaming input. Its argument uses settings file keys, not fields of the options object. Consult the `applyFlagSettings()` reference for the schema and for which keys take effect mid-session.

```typescript
// session is the object returned by query()
await session.applyFlagSettings({ effortLevel: "high" });
```